A front-end designer who codes likes her live preview large on one side and the chat tucked beside it, while her colleague, a platform engineer, wants the terminal and the code changes front and center. Neither wants a fixed layout chosen for them. In the redesigned Claude Code desktop app, released on April 14, 2026, every pane is drag-and-drop.

The terminal, the preview, the diff viewer and the chat can each be dragged into whatever grid matches how a person works. The designer can give the preview the prominent spot and place the chat next to it, and the engineer can arrange the terminal and diff viewer side by side.